An executive assistant, Odile, lets Claude read her calendar from the team's Slack channel. She never wants it touching the tool that removes events, however a request of hers is worded. Her habit so far has been to add "don't delete anything" to each message.

A tool permission replaces that habit. Claude Tag uses personal connectors, the tools on a member's own claude.ai account, according to the permission on each tool. In a channel thread, Claude doesn't use a tool set to **Blocked**. Odile can block the tool herself, or an Owner can block it for the whole organization, and the outcome in the thread is the same: Claude leaves that tool alone. This holds after she has allowed the task with **Allow** or **Allow with review**, and her other tools follow their own permissions.